**Is my token corrupted if the API wants "a valid string"?**

*I refactored our Claude API headers, and fallback credit retries now fail with a type complaint. I assumed the token got mangled.*

A damaged token gives `invalid or malformed`. The message you're seeing is about the token's form:

```text
fallback_credit_token: Input should be a valid string
```

This 400 `invalid_request_error` appears when the token is sent as an object and the request lacks the `fallback-credit-2026-07-01` beta, which your refactor may have dropped. Either add that beta to the request or send the token as a plain string. While you're editing headers, keep the betas the same on the refused request and the retry, because a beta on only one of them can fail the match.